**Can I flip "Public projects" off for a day in Claude Enterprise as a test and then flip it back? I assume it only affects new projects.**

That assumption is wrong, and the test would leave a lasting effect. Turning "Public projects" off applies to projects that already exist: every public project (a workspace with its own persistent context and files) becomes private, and anyone who wasn't added to one loses access. Switching the setting on again doesn't restore them, because those projects stay private. While it's off, nobody can make a new project public, although sharing with named people or groups continues. Sharing a project with a group is in beta.